# Worked example: a morning with Claude Tag in an engineering channel

The channel in this example uses **Respond automatically**, the default option of the **How Claude participates** setting.

**9:05.** Priya posts `@Claude why is the checkout build failing?` Within a few seconds an emoji reaction appears on her message, showing that Claude picked it up. The message has gone to the channel's own session, the one Claude works from at the top level of the channel. A simple question would get an answer in a thread under her message. This one needs investigation and tools, so Claude starts a working session in that thread instead.

**9:20.** Marco writes a new top-level message with no mention: the failure began after yesterday's dependency update. That detail adds to the bug Claude is already investigating, so Claude passes it to the working session in Priya's thread. Nothing is posted under Marco's message or elsewhere in the channel. Whatever the detail changes, Claude reports in Priya's thread.

**9:40.** Lena asks, untagged, which day the release was moved to. The date is in the channel's history and the answer fits in one message, so Claude may reply briefly in a thread under her question. Here it does, and the reply carries the plain name **Claude**.

**10:15.** A separate thread ends with Tomas saying the meeting notes still need summarizing. That is a concrete next step Claude could take for him, so it may offer in that thread to do it. The offer would be either a one-line reply that everyone can see or a private suggestion visible only to Tomas.